A library's interlibrary-loan agent hunts for a rare book by querying one catalog after another, thinking between lookups. Its developer worries that every returned search result counts as a new user turn and will wipe out the cached history, and considers bundling all the searches into one giant tool.

That redesign is not needed for caching. When thinking is used with prompt caching in the Claude Messages API, the cache remains valid as long as the user messages contain only tool results.

The exception arrives with other user content, such as a patron's typed follow-up. Claude Opus 4.5 and later Opus models, Claude Sonnet 4.6 and later Sonnet models, Claude Haiku 5.5, and all Claude Fable and Claude Mythos models keep the cache valid there too by default. On other models, that content invalidates the cache and strips earlier thinking blocks.